**Which Claude model impressed Snowflake, and what did they say about it?**

It was Claude 3.5 Sonnet. In Anthropic's Snowflake case study, Arun Agarwal, Lead Product Marketing Manager for Cortex AI at Snowflake, said: "Anthropic's Claude models are raising the industry bar for intelligence. Claude 3.5 Sonnet impressed us with its advanced reasoning capabilities, strong knowledge retention, and high coding proficiency — giving us confidence in its ability to power enterprise-grade applications for our customers." The three qualities he singled out were reasoning, knowledge retention and coding proficiency. Cortex AI is the platform Snowflake's customers can use to interact with their data.